Forty to fifty rows of income statement data go from Excel into the final research report in full. Revenue, COGS (cost of goods sold), Gross Profit, Operating Expenses, EBITDA, Net Income and the remaining line items are carried over, across both the historical columns (2020A-2024A in the workflow) and the projected ones (2025E-2029E). This instruction to copy the whole Income Statement tab of the financial model into Word produces the table headed Historical Income Statement in Task 5 of the initiating-coverage skill, part of Anthropic's financial-services repository.